The operations director of a construction firm wants to hand over every file a court demand mentions and be done with it. The firm's counsel, Adaeze, has to explain why neither sending everything nor sending little is safe.

Anthropic's claude-for-legal repository gives her a short list. According to the subpoena-triage skill in its litigation-legal plugin, subpoenas arrive with deadlines, and a response can fail in four ways:

1. Missing the deadline.
2. Over-producing, which can waive privilege or mean bearing a burden the company should have objected to.
3. Under-producing, which creates contempt exposure.
4. Missing a motion-to-quash window, the period for asking the court to set the subpoena aside.

The director's plan risks the second failure. Running `/subpoena-triage` on the document has Claude classify and analyze it and draft a compliance plan with an objections framework for Adaeze to review.